**Q: When a site emails me a login code, can Claude grab it from my inbox instead of me copying it over?**

Yes, if your administrator turns on `builtinBrowserSignInCodesEnabled`, a boolean in Claude Desktop on 3P (third-party deployments) since 20.10192.0 that is not available in the Admin Console. Claude can then find a one-time sign-in code in your connected apps, such as email, and offer it for you to approve. This applies in the built-in browser and in Claude in Chrome, and you can always type the code yourself.

Claude offers no code at sites the app knows as banks or payment sites, or at the sign-in services of Google, Apple, Microsoft, Okta, Auth0 and GitHub. Any code Claude finds stays in the chat, and in any logs that hold the chat.